**Code graders**

A code grader evaluates a model's output programmatically, and it can implement any check that can be written as code. Claude Academy's Claude with Amazon Bedrock course lists these common uses in prompt evaluation:

- Checking output length
- Verifying that the output does or doesn't contain certain words
- Validating syntax for JSON, Python or regex
- Computing readability scores

There is a single requirement: running the code must return some measurable signal.